**`--platform=linux/amd64 --provenance=false` for the Claude apps gateway image**

The build flags `--platform=linux/amd64 --provenance=false` produce a Claude apps gateway container image that deploys on Google Cloud. They are the fix for the deploy-time error `Container manifest type … must support amd64/linux`, which has two possible causes: the image was built on a host that isn't amd64, or buildx, Docker's build tool, emitted an OCI image index. Rebuild the gateway image with both flags, push it to Artifact Registry, and run the deploy again.